One kind of file can hold a whole Claude Code conversation, plus whatever credentials the process had, and still remain after you clear local data. Running `claude purge` leaves it in place, and Claude Code's retention sweep of old data passes over it as well, so removing it is a manual step. These are the `.heapsnapshot` files, and they are written when someone on the machine runs the `/heapdump` command.